The hiring-screener skill in Anthropic's small-business plugin limits what Claude decides about a new hire's classification for payroll. When it is genuinely unclear whether the person is an employee or a contractor, or whether the person is exempt or non-exempt, the skill tells Claude to say so and point the business owner to their accountant. Claude is not to pick a classification itself in that situation. The skill notes that classification has legal and tax consequences and that a mistake discovered six months later is expensive.